**Q: How fast is Pelanor's cost analysis, and how granular does it get?**

According to Anthropic's case study on Pelanor, the company's Claude-powered cloud cost platform delivers insights in seconds that previously took weeks of analysis. On granularity, the case study says the platform enables cost attribution, which means tying spending to whatever caused it, down to individual customers, features and code changes. An enterprise using Pelanor can therefore connect cloud spending to a particular customer, a particular feature or a particular change to the code, where traditional tools, in the case study's account, show only billing summaries.